The structured outputs feature of the Claude API, which covers JSON outputs (`output_config.format`) and strict tool use (`strict: true`), is compatible with four other capabilities: the Batches API, streaming, token counting and extended thinking. A request that holds Claude to a JSON schema can therefore be batched, streamed, counted for tokens or given extended thinking. Citations and message prefilling are not on that list, because both are incompatible with structured outputs.